**Q: What do I gain by connecting tools to /sprint-planning?**

Connecting tools turns on what the `/sprint-planning` skill, part of Anthropic's product-management plugin in the anthropics/knowledge-work-plugins repository, calls its "supercharged" mode. These extras apply only when the tools are connected, and each kind of tool adds something different. A project tracker lets the skill pull the backlog, create the sprint and assign items. A calendar lets it account for PTO (paid time off) and meetings when working out capacity. Chat lets it share the sprint plan with the team. To check which tools are connected, the skill points users to CONNECTORS.md.